**Who decides when a monitoring agent finds a problem**

Approval of an automated finding belongs to the service owner, who also triages it. Code changes arising from the finding get no shortcut, because they face the same PR review gate as other work. If the Claude agent needs to take an operational step such as a rollback, it can trigger a runbook only when that runbook was approved beforehand. These three checks are how the AI-native SDLC playbook governs the autonomous monitoring loop in Stage 6 (Maintain).